A restaurant group's developer, Tomás, has built a reservation tool for an AI assistant. Whenever the assistant sends a party size the tool refuses, the booking stalls until a staff member steps in and retypes the request.

His tool runs on a Model Context Protocol (MCP) server, and MCP proposal SEP-1303 (created 2025-08-05, status Final) addresses this situation. It proposes treating tool input validation errors as Tool Execution Errors, which are tool results marked `isError: true`, rather than as Protocol Errors, which are standard JSON-RPC errors. The purpose is to put the validation feedback into the language model's context window so the model can self-correct and finish the task without human intervention.

Tomás should return the rejection as a tool result with `isError: true` and text explaining the problem. SEP-1303 is a historical record, so he should confirm the requirements in the current MCP specification.